A university's IT engineer, Tomasz, wrote a nightly job that pulls the permission groups from the school's Claude Enterprise organization. The school has several hundred groups, yet each call brings back only twenty, and the job makes far more requests than he expected.

Twenty is the default page size of the Claude API's List RBAC Groups endpoint, `GET /v1/organizations/rbac_groups`. The optional `limit` query parameter sets the number of items returned per page. It defaults to `20` and accepts values from `1` to `1000`, so Tomasz can ask for much larger pages:

```bash
curl "https://api.anthropic.com/v1/organizations/rbac_groups?limit=1000" \
    -H 'anthropic-version: 2026-10-21' \
    -H "Authorization: Bearer $ANTHROPIC_API_KEY"
```

The maximum is `1000`, so an organization with more groups than that still needs several pages. The RBAC Groups API serves Claude Enterprise organizations only.